**Months of old transcripts still in place**

A team that has run agents for months without deleting anything still has those transcripts stored, because sessions hold state and keep their transcripts until someone removes them. The cleanup has two steps. Save any events worth keeping to logs of your own, then delete the sessions that are no longer needed. Apart from self-hosted Managed Agents under Legacy ZDR, Claude Managed Agents (beta) is not eligible for zero data retention, abbreviated ZDR.